# Release checklist: shipping Claude API compaction from TypeScript

Run through these items before merging a change that enables compaction, the Claude API feature that summarizes earlier conversation context on the server.

**☐ The model is covered.** Support extends to Fable / Mythos 5/5.1/5.2, Opus 4.6+ and Sonnet 4.6+. The model `claude-opus-5-6` falls within that range.

**☐ The call goes through the beta namespace.** Compaction is in beta, so the method is `client.beta.messages.create`.

**☐ Both identifiers are present and each is spelled its own way.** Copying one string into both places is wrong, since the flag is hyphenated and the edit type is not.

```typescript
const response = await client.beta.messages.create({
  betas: ["compact-2026-01-12"],
  model: "claude-opus-5-6",
  max_tokens: 16000,
  messages,
  context_management: { edits: [{ type: "compact_20260112" }] },
});
```

**☐ The assistant turn is saved whole.** Search the code for any place that appends only the reply text to the history. That shortcut discards the `compaction` block, which the API expects back on subsequent requests. The line should read:

```typescript
messages.push({ role: "assistant", content: response.content });
```

**☐ Reviewers know when the feature fires.** The trigger is a count of input tokens, 150K by default, and summarization starts automatically once input reaches it. A short test conversation stays well below the default, so it will not produce a `compaction` block. Such a test also cannot reveal a text-only history bug, which is a reason to check the previous item by reading the code.